**Status line program: allowed install locations**

The status line program, which prints the organization text that Claude Desktop on third-party (3P) shows above the message box, runs only from a location users can't change. On macOS and Linux, root must own the file and every parent folder, group and others must have no write access, and the path can't be under `/home`, `/net`, or `/Volumes`. On Windows, the file must sit under `Program Files` or `Program Files (x86)` on the drive where Windows is installed.